**Q: Compose file is done for our Claude Enterprise MCP tunnel. What else has to exist under `config/` before I start anything?**

Two YAML files, both created from the deployment directory. `config/mcp-proxy.yaml` configures the proxy (the `mcp-proxy` service), including its TLS files, routes and allowed upstream IP ranges. `config/tunnel-client.yaml` configures the tunnel client (the `tunnel-client` service), including the tunnel ID, the connect token path and the list of servers.

Once both are written, set their permissions:

```bash
chmod 644 config/*.yaml
```

The reference `docker-compose.yaml` bind-mounts each file read-only into its container with `create_host_path: false`. The proxy sees its file at `/etc/mcp-gateway/config.yaml`, and the tunnel client sees its file at `/etc/tunnel-client/config.yaml`.